**Getting test cases without writing each one yourself**

A developer who needs inputs for testing a prompt does not have to type them all out. Claude itself can produce them from a description of the kind of input wanted. Writing test cases by hand remains the alternative. Hand-writing and automatic generation with Claude are the two methods that Claude Academy's "Claude with Amazon Bedrock" course gives for creating an evaluation dataset, the collection of test cases that gets combined with a prompt and sent to Claude.